**Background sessions and git in Claude Code 2.1.221**

Background sessions in Claude Code were changed in version 2.1.221, released August 4, 2026, in four ways. They commit and push to preserve their work. They open a draft PR only when the task calls for one. They follow the git instructions in your CLAUDE.md. And they always end by reporting where the work lives.